**Runbook: compacting an agent that runs async tools under a task budget**

*Scope.* A build-and-deploy agent on the Claude Messages API that uses async tools, a task budget and on-demand compaction (beta, header `compact-2026-09-04`). On-demand compaction means sending the `compaction` parameter to get a signed summary block that replaces older messages.

*Before compacting, inspect `messages`.* An async tool can report progress with a `tool_result` block whose `status` is `"running"`. Any request that sets `compaction` while such a block is present returns a 400 error. Waiting for the deploy job to end is not enough: the error continues for as long as the block stays in `messages`, finished tool or not.

*When sizing the request.* The token counting endpoint pays no attention to `compaction`, so including it gains nothing. It can do harm, because a counting request that sets `compaction` hits that same 400 error when a `"running"` result is in its `messages`. Leave the parameter off counting calls.

*Check `output_config`.* Make sure `output_config.task_budget.remaining` is unset. The API answers with a 400 error when that value accompanies `compaction`, and also when it is sent on a later request that carries the block.

*If the plain loop doesn't fit.* Two variations exist, and they can be combined:

- Compaction that keeps recent turns preserves the last turns word for word.
- Compaction in the background lets the agent carry on while the summary is written.

An agent that sends thinking blocks back and adopts either one must also follow the rules for compaction and preserved thinking.